For a nonprofit that needs to identify funders and then draft a grant report, Claude Academy shows the process by following one organization through both tasks. Before that work starts, the learner creates a map of where records are kept and a voice guide. This sequence is the workflow called "Find funders and report on grants with Claude for Nonprofits".